On a hospital facilities team, Marcus is building an automated helper that announces finished repair jobs in Zoom chat. He is building it as a bot, and the only sending address in his notes is one that a colleague used for a user-level script. He asks whether a bot has its own.

It does, according to the API reference in the team-chat skill of the Zoom plugin, a partner-built Claude plugin kept in Anthropic's knowledge-work-plugins repository. The reference labels the Zoom Chatbot API as bot-level and gives this call for sending a bot message:

```
POST /v2/im/chat/messages
```

His colleague's path, `POST /v2/chat/users/me/messages`, belongs to the Team Chat API, which the reference labels user-level. Marcus therefore points his helper at `/v2/im/chat/messages`. For the exact request fields he turns to Zoom's official REST reference, which the plugin's file says to prefer for the authoritative schema.